Two clients, two ledgers: a consultant keeps one client's books in QuickBooks Online and the other's in Bexio. He wants to know which actions Claude can reach for each when posting crypto activity. The Breezing connector, which links Claude to the crypto accounting software Breezing, includes tools for both, and the prefix shows which platform a tool belongs to.

For QuickBooks Online, the tools include:

```
qbo_sync
qbo_accounts_create
qbo_accounts_refresh
qbo_classes_refresh
qbo_entities_refresh
```

For Bexio, they include:

```
bexio_sync
bexio_accounts_refresh
```

Breezing books journals to both platforms, as well as to Xero, and Claude can trigger the sync to the user's accounting platform. The Breezing listing in the Claude marketplace adds that every tool that changes data is flagged, so Claude asks him to confirm before it writes.